**Working with app-defined content in Confluence Cloud**

When an app has defined its own content type in Confluence Cloud, the v2 REST API reaches it as custom content. To filter by a single page, call `GET /api/v2/pages/{id}/custom-content`. Reading, updating or deleting one item uses `GET`, `PUT` or `DELETE` on `/api/v2/custom-content/{id}`. The collection itself is at `GET/POST /api/v2/custom-content`, which must be given `type` and also accepts `space-id`. This is how the confluence plugin in Anthropic's claude-tag-plugins repository documents these calls in its API reference.